**Line by line: one inclusion request and its JSON reply**

Reading a single exchange closely shows how the Compliance API proves that an Access Transparency event sits in your organization's transparency log (beta; response shapes can change). The request below asks about position 41.

```bash
curl --fail-with-body -sS -G \
  "https://api.anthropic.com/v1/compliance/transparency_log/inclusion" \
  --data-urlencode "leaf_index=41" \
  -H "x-api-key: $ANTHROPIC_COMPLIANCE_ACCESS_KEY" \
  -H "anthropic-version: 2026-10-21"
```

- The URL is the inclusion endpoint, called with `GET`.
- `leaf_index=41` fills the required integer parameter, whose lowest legal value is zero. A second parameter, the string `organization_id`, is optional and unused here.
- `x-api-key` carries the Compliance API key.
- `anthropic-version` is set to `2026-10-21`.

A successful reply has four fields:

| Field | How to read it |
| --- | --- |
| `type` | Fixed at `transparency_log_inclusion_proof` |
| `leaf_index` | The position you asked for, repeated back: 41 |
| `hashes` | Sibling hashes in base64, starting next to the leaf and climbing to the root |
| `checkpoint` | The newest signed checkpoint, which includes the tree size |

The log is a Merkle tree in which each event is a leaf, and a checkpoint is a signed statement of the tree's size and root hash. The `hashes` array is the audit path linking your leaf to that root. Evaluate it against the event bytes you retrieved from the Activity Feed, and use the `checkpoint` in this same reply as the target.

Change the `--data-urlencode` line and the failure modes appear. Deleting it, or sending `leaf_index=-1` or `leaf_index=abc`, produces `400`, because the value is missing or is not a non-negative integer. A well-formed index that the latest published checkpoint does not cover produces `404` instead.